**I need to cut an agent off from an MCP server. Quickest route is deleting the `wag` credential, or archiving the whole vault, right?**

Don't do either. In self-hosted Claude Managed Agents, removing or archiving a `wag` credential (used for workload authorization grants, in beta) or its vault causes running sessions to call the MCP server with some other credential, or with none.

Keep both the credential and the vault where they are. Access is stopped elsewhere: remove the MCP server's entries and toolsets from the agent and its subagents, have the authorization server refuse them and revoke their tokens, restart your servers, and revoke any other vault credential for that MCP server at its issuer.